An online course marketplace uses Claude in Microsoft Foundry to generate quizzes, and its developer wants to tell apart the requests made for each training company. A colleague passes along a recipe: create records on the Claude API, get a link confirmed, then add a header. Before following it, the developer checks the deployment and finds that it is hosted on Azure.

The recipe describes user profiles, whose IDs attribute requests to end customers, and it is written for Foundry deployments hosted on Anthropic. Those deployments create profiles in a Claude API organization and send IDs in the `anthropic-user-profile-id` header once the link exists.

A deployment hosted on Azure has a different first step. The marketplace needs to contact its Anthropic account team before it sends any user profile IDs. Checking where a Foundry deployment is hosted therefore comes ahead of any code change.